SEP-990, a Final Model Context Protocol (MCP) proposal created on 2025-06-04, places the enterprise policy check at a token exchange. After the user's login, the MCP client holds a stored ID Token from the identity provider (IdP). It sends that ID Token back to the IdP to exchange it for an ID-JAG, the credential it later presents to the MCP authorization server. The IdP evaluates its policy first and then responds with the ID-JAG. Current requirements are in the MCP specification.